The Adversity Response Planning skill in Anthropic's Bio-Research plugin organizes its workflow into four phases. Phase 1 is Anticipate Failure Modes, which lists and rates likely adversity scenarios. Phase 2 is Upgrade Opportunities, which asks how a fix could also improve the project. Phase 3 is The Ensemble View, which treats the project as a family of possible paths. Phase 4 is Historical Examples, covering PROTAC discovery and a steroid receptor study.